**Finding out when a code execution container expires (Claude Messages API, beta)**

After a request to `POST /v1/messages` uses code execution or another container tool, the response reports which container was involved, when it will expire and which Skills were loaded in it. The expiry time is `expires_at`, a string in date-time format. The identifier is `id`, and the loaded Skills are in `skills`, which can be an array or null. All three sit inside the response's `container` field, which is itself nullable and is filled in when a container tool was used.